**Agent egress allowlist versus firewall rules**

The agent egress allowlist in Claude Desktop on third-party (3P) differs from the hosts that an organization allows on its firewall. The firewall hosts are the ones in the product's firewall rules, such as always required hosts and inference provider hosts, and they are allowed on the firewall itself. An administrator should treat the allowlist and the firewall rules as two distinct things when deploying the app.